Claude Tag, the Claude app that works in Slack channels, leaves two kinds of data with Anthropic for the conversations it takes part in. One is a transcript of each conversation, containing everything Claude read while working. The other is the set of memory notes Claude keeps for each channel. Removing a message in Slack does not take it out of a transcript that already contains it.